Porting a recruiting platform's interview-guide generator from Python to TypeScript looked mechanical. The developer kept the `.stream()` call, typed `stream.get_final_message()` out of habit, and found that the name belongs to a different SDK. A colleague doing the same port for a Ruby admin panel hit the same problem.

All three Anthropic SDKs open a Messages API stream with `.stream()`, which keeps the HTTP connection alive using server-sent events. The helper that then gathers every event into the complete `Message` object is named differently in each:

- TypeScript uses `stream.finalMessage()`.
- Ruby uses `stream.accumulated_message`.
- Python uses `stream.get_final_message()`.

Whichever name applies, the result is identical to what the non-streaming create call returns, so the generator can save the finished interview guide without processing events itself.